**Handling `restart: true` in the bash tool**

`restart: true` is the input through which Claude asks to restart the session of the Claude API bash tool (`bash_20250124`):

```json
{"restart": true}
```

The developer's application owns the shell, so it performs the restart. It kills the shell process, starts a new one, and returns a `tool_result` block that confirms the restart. The restarted session starts clean: the working directory, the environment variables, and any running processes are gone.